A developer who wants to know how Claude Mythos 5.1 was evaluated for safety, or what was decided about its deployment, reads the same document as someone asking those questions about Claude Fable 5.1. Mythos 5.1, which requires verification by Anthropic for access, is Fable 5.1 for verified organizations, with matching specifications and pricing. Both sets of questions are answered in the shared Claude Fable 5.1 and Claude Mythos 5.1 system card, a single publication whose address names the two models: https://www.anthropic.com/claude-fable-5-1-mythos-5-1-system-card.